The Juicebox plugin, according to its entry in the Claude marketplace, connects Juicebox to Claude so that users can explore their sourcing insights and set Juicebox Agents to the job of finding candidates. The entry names two ways to use the connection. One is asking questions about usage, projects and outreach. The other is launching a Juicebox agent straight from a job description.